**Checking stops against recorded tasks**

Stops are hard limits on a Claude API agent: a timeout in seconds, a turn cap on model calls, and `max_tokens` on the tokens emitted in a turn. A stop alone cuts the task off with no answer. For that reason, count how often each proposed stop would have fired on tasks you have already recorded before you set it. Every recorded task that crosses the limit is one that would have ended unanswered.